Telling a suspicious signal apart from evidence that needs expert escalation is part of reviewing what Semrush Backlink Audit reports. The Claude marketplace listing for the Semrush Skills - Automations.app plugin assigns that job, going through the audit's findings and drawing this distinction, to the skill called `semrush-backlink-audit`.